Which configuration should a developer edit to change something in Claude Managed Agents? It depends on whether the change concerns the agent or the place where the agent runs. A new system prompt, a different model, an added skill or a changed tool list concerns the agent, so it belongs in the agent config. Anything that describes the sandbox is kept separately, in the environment config.